A logistics company writes its backend in Go, and Tomasz has been asked to add a Model Context Protocol (MCP) server so that assistants can look up shipments. He worries that a Go server will describe its tool inputs in an older schema format than the clients expect.

The MCP Go SDK covers this. SEP-1613, the MCP proposal created on 2025-10-06 that reached Final status, set JSON Schema 2020-12 as the default dialect, meaning the version assumed when an embedded schema has no `$schema` field. The proposal reported that the Go SDK had completed an explicit implementation of 2020-12, confirmed by @samthanawalla in the discussion on PR #655.

That report reflects the SDK as of the proposal. For binding requirements today, Tomasz should read the current MCP specification and its changelog.